Anthropic-hosted sessions are Claude Code sessions that run in an Anthropic-hosted environment. In that environment, Claude Code can start even though Bash sandboxing dependencies are missing. When it does, it runs commands unsandboxed, outside the limits of the organization's sandboxing policy. Bash sandboxing is the feature that has the operating system restrict where Claude's shell commands can write and which hosts they can reach, and administrators require it through managed settings.